Ravi serves his gym-scheduling tools at `https://your-server.example.com/mcp`. While debugging a failed Claude connector sign-in, he copied a test command that requests a metadata address at the bare domain. He isn't sure it matches a server whose URL ends in `/mcp`.

It needs one change. During OAuth discovery, Claude reads the MCP server's protected resource metadata (RFC 9728), the document that lists the authorization server. When the MCP endpoint URL includes a path component, that path is appended to the well-known path. For Ravi's endpoint the result is `/.well-known/oauth-protected-resource/mcp`.

He should run the check from a public network with the path included:

```bash
curl -i https://your-server.example.com/.well-known/oauth-protected-resource/mcp
```

A working setup returns `200` with valid JSON. If Claude can't read this metadata, the connector can show "Couldn't reach the MCP server."